**Welcome note for application developers on a self-hosted Managed Agents server**

Our team runs self-hosted Claude Managed Agents, which means that the Managed Agents service and its sandboxes live on our own infrastructure. A cloud account and an on-premise data center both qualify as a home for it, and organizations obtain access through their Anthropic account team.

**If Managed Agents is new to you.** Claude works as an autonomous agent. You define the agent, open a session, and trade events with it while it does the job. No earlier experience with Anthropic's hosted version is needed.

**Two phrases you will meet.** "The hosted service" is the service as Anthropic operates it. "Your server" is our copy, with its own database. The API is the same on both, so your code and scripts talk to our server with the SDK or the `ant` CLI. The general Managed Agents documentation holds for us as well, apart from the differences from the hosted service, the main ones of which Anthropic lists.

**Working in a browser.** The server has a console, a webpage at the server's address. Sign in through our identity provider, and you can create agents and run sessions there.

**A second CLI.** Operators use the admin CLI, `cma-server-admin`, to create environments and their environment keys. It runs on Linux (x86-64 and Arm) and on macOS with Apple silicon.

**Who runs the agent's tools.** The server program, `cma-server`, never executes an agent's shell or file tools. Workers do so in our sandboxes: they poll the server, take work from it and run the tools. Each worker is either an `ant beta:worker` command or an SDK worker.